**PURPOSE and USAGE in a command's documentation comment**

PURPOSE and USAGE are two headings in the HTML documentation comment of a Claude Code slash command, as defined by the documentation-patterns reference in the plugin-dev command-development skill. PURPOSE explains why the command exists: the problem it solves, its use cases, and when to use it versus when not to. USAGE gives the basic syntax: the invocation pattern, required versus optional arguments, and default values. The template shows them this way:

```markdown
PURPOSE:
Detailed explanation of what this command does and why it exists.

USAGE:
  /command-name arg1 arg2
```